**Trying out a telemetry destination from Rust**

An organization's telemetry destination can be put to the test by posting to its `/test` path: `POST /v1/organizations/telemetry_destinations/{destination_id}/test`. The outcome arrives in the Anthropic Rust SDK as a `BetaTelemetryDestinationTestResponse` once the call is awaited. The beta method responsible accepts a `TelemetryDestinationTestParams` value and is simply named `test`, found on `client.beta().organization().telemetry_destinations()`.

```rust
// test_params: TelemetryDestinationTestParams; returns BetaTelemetryDestinationTestResponse
client.beta().organization().telemetry_destinations().test(test_params).await
```